**I pointed Remote Control at my own settings file and it won't launch. Something about sessions skipping part of the file?**

The file you passed to `claude remote-control --settings` has a problem, so Claude Code doesn't start Remote Control, because the sessions would skip part or all of that file. The message ends with the specific reason. For broken JSON it reads:

```text
Error: Remote Control did not start, because sessions would skip part or all of the --settings file ./rc-settings.json: Invalid or malformed JSON
```

Read the text after the file path, correct whatever it names, and run your command again. In this example you would repair the JSON in `./rc-settings.json` and then rerun:

```bash
claude remote-control --settings ./rc-settings.json
```